Early start, where a session begins while the user types the first message, extends to Code sessions over SSH and in WSL in Claude Desktop 20.3155.0 or later on 3P. It applies in a folder that the user already trusts and, for SSH, on a host that Claude Desktop is connected to. The SSH host then gets the organization's inference credential even if the user never sends the message. In earlier versions, these sessions start at the first message.